**`window.open()` and `target="_blank"` in an embedded site**

`window.open()` calls and `target="_blank"` links open nothing from a website embedded in an MCP App in Claude. The site inherits the sandbox of the view around it (a view is one rendered instance of the app's UI), and the browser treats the site as a third-party frame. Route links through the view instead:

1. The site posts a message to the view.
2. The view's script verifies `event.origin`.
3. The view sends `ui/open-link`.